**`start_block_index`, `end_block_index` and how you split content**

Citations of a Claude API `search_result` block use `start_block_index` and `end_block_index` to identify which text blocks in the result's `content` array they cover, and `cited_text` holds exactly those blocks' text. Breaking long content into logical text blocks therefore gives Claude finer citation boundaries. Below, the rate limit can be cited separately from authentication:

```json
{
  "type": "search_result",
  "source": "https://docs.company.com/api-guide",
  "title": "API Documentation",
  "content": [
    { "type": "text", "text": "Authentication: All API requests require an API key." },
    { "type": "text", "text": "Rate Limits: The API allows 1000 requests per hour per key." }
  ],
  "citations": { "enabled": true }
}
```